**Code review: showing zoom results while a tool runner works**

The code under review uses the Anthropic Python SDK's beta tool runner and follows the Claude Cookbook zoom-tool notebook (November 22, 2025). `zoom` is a tool that returns a magnified image crop, and `show_tool_result` is the notebook's helper that displays the images among a result's blocks.

```python
runner = client.beta.messages.tool_runner(
    model=model,
    max_tokens=8192,
    tools=[zoom],
    messages=messages,
    max_iterations=20,
)
for message in runner:
    called = [block for block in message.content if block.type == "tool_use"]
    for block in called:
        print(f"[Tool] {block.name}({block.input})")
    if called:
        peek = cast(Any, runner.generate_tool_call_response())
        for tool_result in peek["content"] if peek else []:
            if isinstance(tool_result["content"], list):
                show_tool_result(tool_result["content"], show_text=False)
```

**Finding the calls: correct.** Iterating over the runner yields messages. Filtering their content for `type == "tool_use"` picks out the tool calls, and `name` and `input` are enough for a log line.

**Does the peek execute the tool twice? No.** `runner.generate_tool_call_response()` returns the `tool_result` message that the runner is about to send. The runner caches that response and uses the same one internally, so looking at it causes no second zoom.

**Is the `isinstance` check needed? Yes.** When a tool call errors, its `content` is a plain string and not a list of blocks. Only successful zooms have images to display, so strings are skipped.

**One case passes the check without an image.** The zoom tool takes `image_index` (0 for the first image, 1 for the second) so that it can handle several images. For an index out of range, it returns a list with one text block:

```python
return [{"type": "text", "text": f"Error: image_index {image_index} is out of range"}]
```

That result is a list, so it reaches `show_tool_result`, which displays nothing for it while `show_text=False`.